**Where to ask for help with Claude apps gateway**

An operator with a question about Claude apps gateway, or a problem to report, has three places to turn. The organization's Anthropic account team can be contacted directly. An issue can be filed at `github.com/anthropics/claude-code/issues`, the Claude Code GitHub repository, provided that any logs or debug files attached publicly are first checked and redacted. The remaining channel for questions and feedback is Claude Code support.